**Admin key works for members but is rejected for service accounts. Why?**

*Same `sk-ant-admin` key, same Anthropic organization. I figured an admin key could do everything.*

An Admin API key covers most Admin API endpoints, but some are OAuth-only. Service accounts, federation issuers and federation rules reject API keys and require an OAuth token with the `org:admin` scope. The same applies to requests that create, change or delete a telemetry destination.

To make those calls, put an `org:admin` token in `ANTHROPIC_AUTH_TOKEN`, which the default Anthropic SDK client and the `ant` CLI read automatically. Leave `ANTHROPIC_API_KEY` unset in that shell, since both tools use the API key when the two variables are set.